The agenda of "Best Practices for Government: Expanding Claude Across Your Department", an Anthropic webinar scheduled for January 20, 2027, opened with the item "What you need beyond model access". Under that heading Anthropic named four things that a government department has to set up when it rolls out Claude: its gateway, cost tracking, managed settings and device rollout. The webinar was to explain how to set these up for departments that already access Claude through a cloud provider.